Pradeep Nair finished coding an optional protocol add-on in his company's MCP client, yet a server that offers it still behaves as though his client has never heard of it. The logic passes his tests; he simply never told the server.

Model Context Protocol extensions are opt-in, and a client uses one only if both client and server declare support. On the client side, the declaration belongs in the `extensions` field of `io.modelcontextprotocol/clientCapabilities`, which the client sends in the `_meta` of each request. It travels with every request, so Pradeep should add it wherever his client builds `_meta`. Each official extension has an identifier, such as `io.modelcontextprotocol/skills` for Skills over MCP. The other half of the same step is reading the server's `extensions` from its `server/discover` response.